Conversation history that an AI security server saw in an Inference hooks prompt frame isn't repeated when Anthropic reports the tool calls from that model call. Only Claude's newest `assistant` message is included, holding one `tool_use` block per listed call alongside any `text`, ordered as produced. A future protocol version may add older messages in front, so Claude Enterprise organizations building such servers should take the final entry of the tool call frame's `messages`. In Python, where `frame` is the parsed request body:

```python
assistant_message = frame["messages"][-1]
```